Non-blocking delegation is the preferred pattern for an orchestrator built on Claude Fable 5. The orchestrator is the agent that hands out work, and subagents are the agents that carry out the delegated subtasks. Communication between them should be asynchronous, so the orchestrator does not block until each subagent returns. A matching prompt reads:

```text
Delegate independent subtasks to subagents and keep working while they run. Intervene if a subagent goes off track or is missing relevant context.
```